Switching between a Mac at home and a Windows PC in the studio, a podcast producer keeps looking around the Claude window for a way to look things up, and he would prefer to keep his hands on the keyboard anyway.

In the new look for Claude on the web and Claude Desktop, Search is at the bottom of the sidebar. A keyboard shortcut opens it as well: Cmd+K on his Mac, and Ctrl+K on Windows and Linux.

The new look is in beta and rolling out gradually on Free, Pro, Max, and Ultra plans. On the studio PC it requires Claude for Windows version 6.0 or later, or a recent version of Chrome, Edge, or Firefox.